**Q: Knowing that a competitor has a blog doesn't tell me whether it's any good. Does `/competitive-brief` have a way of judging that?**

It has a Content Quality Assessment with five questions. The competitive-brief skill, part of the marketing plugin in Anthropic's knowledge-work-plugins repository, checks depth, meaning whether content is surface-level or comprehensive. Freshness asks whether it is regularly updated or stale. Engagement asks whether posts get comments, shares and links. Production value distinguishes text-only content from multimedia. Thought leadership asks whether the content offers original insights or rehashed content. The assessment is part of the skill's content gap analysis methodology, together with the tables that compare topics and formats across companies.